**Context window size in retrieval augmented generation (RAG)**

The context window, the amount of content a model can take in at once, directly determines how much retrieved information a RAG system can use. RAG is the technique of supplying Claude with material from internal knowledge bases or support documents so it can answer domain-specific questions. Larger context windows allow better use of the retrieved material, which leads to better performance. The evaluation in the Claude Cookbook RAG guide, published July 2, 2024, presented this relationship in a reference answer.